**`url` on `anthropic_beta_organization_webhook`**

The `url` of `anthropic_beta_organization_webhook`, and of its two data sources, has been marked sensitive since Anthropic Terraform provider 0.2.0 (2026-12-15), because it can carry a credential. Plans show it as `(sensitive value)`. This was a breaking change: a root module output that passes the URL on fails with "Output refers to sensitive values" until the output gets this line:

```hcl
sensitive = true
```